Check for a Workload Identity Federation rule scoped to `workspace:manage_tunnels` before installing the Helm chart for Claude Platform's MCP tunnels (research preview) with its default credential setting. That default depends on the rule, and in exchange nobody has to copy a long-lived secret by hand. The setting is `setup.enabled: true`. Helm's name for it is Managed mode, and elsewhere it goes by programmatic access or the programmatic flow.